**Q: I figured Claude would just line up the numbers from the proposals and leave the judgment to me. Will it point out the gotchas or tell me who to go with?**

It can do both alongside the spreadsheet. In Claude Academy's payroll example, where the prompt asked for hidden fees and concerning terms to be flagged, Claude listed three red flags: WorkForce Central's 24-month contract with a 90-day cancellation notice, TeamSync HR's $500 implementation fee buried on page 8, and PayFlow Pro's minimum of 5 employees for benefits admin.

Claude also gave a recommendation based purely on the numbers, matching each vendor to a priority. PayFlow Pro suited flexibility with its month-to-month term, WorkForce Central's flat rate suited a company certain to pass 30 employees that year, and TeamSync HR, the most expensive, had the tightest Slack integration.